Claude Code has a stable release channel as well as a latest one. Anyone who would like Claude Code to track stable in place of latest makes that choice with the `autoUpdatesChannel` key. It is accepted in all four settings locations, so a user, a project, a local configuration or an organization's managed settings can carry it.